# Five false signals of safety when stopping a self-hosted Claude Managed Agents sandbox

Several things look like success while a sandbox's code, or a leaked credential, is still active.

**"`kubectl` said `deleted`, so the pod is gone."** On Kubernetes, that message prints before the pod stops. The old pod can run until the command returns, and a replacement pod can start. If the command hangs, Ctrl+C leaves the delete in effect; continue by killing the processes in the pod named `${POD:-$SANDBOX}`, the pod you were deleting.

**"`--force` made it disappear."** The flag only hides the pod. Its code isn't stopped, so don't add it.

**"The session ended and there's no sandbox left."** The dispatcher, which starts sandboxes on Kubernetes, deletes a session's sandbox minutes after the session ends. The stop commands then find nothing, yet a pod showing `Terminating` can run its code for up to 6 minutes on a `Ready` node. Deleting it again doesn't always shorten that. Because `/workspace` can go with the pod, settle whether to copy the session's files first.

**"Six minutes is the worst case."** That bound holds only on a `Ready` node. If the pod still shows `Terminating` after its processes are killed and the node isn't `Ready`, there is no time limit. Powering off the node's machine stops the code, but it also ends the node's other pods, whose commands can run again, and leaves all of the node's sessions waiting until the node is repaired or deleted. If you can't wait, power off first and delete the node only afterward.

**"I revoked the key, so its connections closed."** Event streams opened with a leaked key or worker token can stay open until the servers restart, and a restart erases a server that has no database. A stream opened with a single sign-on token ends a minute after that token expires.